A gardening newsletter uses an agent that only looks things up on two horticulture sites. Its developer assumed that any web lookup calls for full internet access.

An agent in Claude Managed Agents (beta) that uses only the `web_search` and `web_fetch` tools does not need `unrestricted` networking when its sites can be listed. Under `limited` networking, the cloud environment's `allowed_hosts` list applies to those two tools as well, so the sites go there:

```json
{
  "type": "limited",
  "allowed_hosts": ["plants.example.com", "soil.example.org"]
}
```

Adding a host has a side effect. The list is shared, so each entry is also open to the sandbox, the Linux container where the agent's code runs. The newsletter's developer should expect that sandbox code can reach both hosts, just as the search and fetch tools can.